**Requirements for the Claude Cookbook's financial Skills notebook**

*Question:* Prereqs for running the finance Skills notebook? Will an older `anthropic` 1.x install do?

*Answer:* An install below 2.0.0 doesn't meet the requirements. The Claude Cookbook notebook "Claude Skills for financial applications" (October 15, 2025), a Python notebook that uses Claude's Excel, PowerPoint and PDF Skills, lists three requirements: a configured Anthropic API key, Anthropic SDK 2.0.0 or later, and an activated virtual environment. Install the SDK from the requirements file:

```
pip install -r requirements.txt
```

The notebook also assumes that you completed Notebook 1, "Introduction to Skills". If you haven't, complete that setup first, verify your environment with its test cells, and make sure that you can create and download files.